Shell command hooks defined in `.claude/settings.json` reach a Claude Agent SDK application only if that file is loaded. Default `query()` options load shell command hooks from settings files, but an explicit list of sources that leaves out the one containing your hooks loses them. Add `"project"` to pick up `.claude/settings.json`. The option is named `settingSources` in the TypeScript SDK and `setting_sources` in the Python SDK:

```typescript
const options = { settingSources: ["project" as const] };
```

```python
options = ClaudeAgentOptions(setting_sources=["project"])
```